Code execution tool v2 replaced the original code execution tool when Anthropic launched it in beta on September 2, 2025. The original, a beta release from May 22, 2025, was limited to Python. The second version offered Bash command execution and direct file manipulation on the Claude Platform, and those capabilities included writing code in languages other than Python.